**Q: I keep seeing "Claude Console" mentioned. What is it actually for?**

The Claude Console is for organizations that build with the Claude API. An organization creates a Claude Console account and then does four things there:

- It creates API keys for the Claude API.
- It adds users to its team.
- It sets up billing.
- It experiments with Claude on the Workbench.

So if your question is about credentials, team membership, payment setup, or trying Claude out for an API project, the Claude Console is where to go. Keep in mind that access to the Claude API is subject to Anthropic's Commercial Terms of Service.